Two things determine how much AI agents can help a security team, in Anthropic's view: the data the agents can reach and how safely the organization can ship changes. Improving both is the aim of the projects in Michael Moore's article "Seven security projects for defenders to start now." In that December 18, 2026 piece, Anthropic also stated its continued optimism that, over the long run, AI will favor defense.